Email invitations outside your organization, when turned off in a Claude Team or Enterprise organization, blocks access for the outside people whom users had already invited to artifacts. The block lasts until the setting is turned back on. Invitations that were accepted are not deleted in the meantime. Pending invitations keep their original deadline and still expire 30 days after they were sent.